**A trained model is not a database**

Keeping text as a database would, or reaching back into the original material after training has finished, is not how Anthropic's models work. The content used in training serves to teach patterns and connections between words and content, and the finished model can neither access that original data nor draw from it. Anthropic states this about its trained AI models, such as Claude, when explaining privacy rights requests relating to training data.